**Our department has its own escalation matrix, though I handle a few things differently myself. Which version should I give the employment-legal interview?**

Give it the department's. In Part 2 of the cold-start interview for the employment-legal plugin, in Anthropic's claude-for-legal repository, Claude is told to ask for any shared playbook, escalation matrix or delegation-of-authority policy set at the team or department level. You paste or link it, it serves as the baseline, and your personal overrides are asked about separately. Claude is also instructed to ask for a termination checklist, a severance template, an offer-letter template or an existing review-trigger playbook. If you share those, it extracts the triggers and escalation points so that you don't have to describe them.